A customer at Arjun's electronics shop returns a pair of headphones, and Arjun asks himself whether Claude, already connected to his payment account, can send the money back for him.

It cannot. The Pine Labs One connector for Claude does not initiate payments, refunds, payouts or transfers of funds, so Arjun has to issue the refund some other way. What the connector does let a merchant do is look at account information: the merchant profile, stores, POS terminals (the point-of-sale devices), recent transactions, transaction summaries, settlements, payouts and service-ticket status. Arjun can therefore have Claude show his recent transactions through Pine Labs One to find the headphone sale, while the refund itself stays outside the connector.